**My tool is slow, but I returned its result before `expires_at`. Claude's script still hit a `TimeoutError`. Isn't that timestamp my deadline?**

No. With programmatic tool calling on the Claude API, Claude's code pauses in a code execution container while it waits for your tool result. That pending call times out after about 4 minutes and raises a `TimeoutError` inside the code.

The clock starts when Claude's code makes the call, which is before the paused response reaches you, so you have less than the full window once it arrives. The container's `expires_at` timestamp on the paused response falls after the call times out. A result can therefore beat `expires_at` and still be too late. Budget your tool's work against the roughly 4-minute limit instead.